# Decision Guide: Does Claude's PDF Support Fit the Task?

Through the Claude API, Claude accepts PDF files directly and analyzes them. The questions below help a developer judge whether that feature matches a document-processing need.

**Is the information in ordinary prose?** Claude reads the text throughout the document, so a PDF made mostly of paragraphs is covered.

**Is some of it in pictures or charts?** PDF processing in Claude is not limited to extracting text. Images and charts embedded in the file can be analyzed too, so a question about a chart in a report can be put to Claude along with the PDF that contains it.

**Does the task depend on how the document is laid out?** Structure and formatting are among the things Claude understands in a PDF, in addition to the words themselves.

**What kind of result is wanted?** Three kinds of need all fit:

| Need | Example request |
|---|---|
| Summary | Condense an article into one sentence |
| Data analysis | Describe what the figures in a report show |
| Specific content extraction | Pull out one particular passage or value |

**Does the file mix several kinds of content?** Text, images, charts, tables and structure are all handled by the same capability, which makes Claude essentially a one-stop solution for getting information out of PDF documents. A file that combines a photo, running text and a data table, for example, can be sent as one PDF with one instruction describing the result that is needed.